**Troubleshooting: an eval's scores look precise but cannot be trusted**

These entries cover an eval used to compare models, prompts or configurations on the Claude API. Every cause listed is high severity, meaning it is likely to make the numbers actively misleading. Several have small remedies that an auditor should make as well as report.

**Symptom:** Rows marked as failures include runs that never completed.
**Cause:** Infrastructure errors are being scored as failures.
**Remedy:** Adding a `status` field to the results is a small change that lets errored runs be told apart.

**Symptom:** Cases where the system gave no answer appear among the "negative" results.
**Cause:** The eval conflates "no answer" with "negative".
**Remedy:** Record them as distinct outcomes.

**Symptom:** A hillclimb (iterative tuning against the eval) shows a healthy gain on train and a flat held-out set.
**Cause:** The split was selected by score, so the worst-scoring cases landed in train.
**Remedy:** Re-draw the split at random, stratified by `tags[0]`, and check that train and test means agree within noise at baseline.

**Symptom:** Differences between configurations are smaller than run-to-run variation.
**Cause:** The noise floor exceeds the effect being sought. For a pass-rate, 100 cases × 2 reps still leaves about ±7 points.
**Remedy:** More reps are the cheapest lever, followed by more cases.

**Symptom:** The same output receives different grades on different runs.
**Cause:** The judge, the component that assigns grades, is non-deterministic.
**Remedy:** Look for unpinned randomness; pinning a seed is one of the common small fixes.

Two other small fixes that come up in audits are normalising values before comparing them and randomising A/B.